`response.content` is what a Python application must store as the assistant turn when it uses compaction, the beta Claude API feature (Fable / Mythos 5/5.1/5.2, Opus 4.6+, Sonnet 4.6+) that summarizes earlier context server-side. The list holds every block of the reply, including the `compaction` block that the API returns when compaction runs. Subsequent requests must carry that block.

```python
messages.append({"role": "assistant", "content": response.content})
reply = next(block.text for block in response.content if block.type == "text")
```

The extracted text is fine for display, but saving only that text drops the `compaction` block from the history.